A math homework helper tries to make Claude work harder once a student reaches proofs. Its InvokeModel request to Amazon Bedrock comes back with a 400 error:

```text
messages.6.output_config: Extra inputs are not permitted
```

The number is an index into `messages`. Here the entry at index 6 is a `role: "system"` message that sets `output_config.effort`, which changes effort mid-conversation. This feature, per-message effort, is in beta on the `bedrock-runtime` endpoint, and the error can appear when either of its two requirements is missing:

1. The request sends the `mid-conversation-output-config-2026-07-01` beta through InvokeModel.
2. The model is one listed as supporting per-message effort for Amazon Bedrock (`bedrock-runtime`).

Meeting just one is not enough. If the beta is already being sent, the developer should check the model next, and if the model is supported, look for a missing beta.